**Status 200 with nothing in `content`**

A call to `claude-opus-5-6` on the Claude API returns status 200, yet code that grabs the first item of `content` finds nothing there. A declined request can look exactly like this: the status signals success, no error is raised, and a decline that happens ahead of any output leaves the array with zero items. The relevant fields of such a response are:

```json
{
  "content": [],
  "stop_reason": "refusal"
}
```

The field that identifies the case is `stop_reason`, and its value is `refusal`. Look at it before touching `content`.